On Monday, Aisha's recipe-costing Agent Skill activated for a test prompt; on Tuesday, with nothing changed, the identical prompt left it untouched. She suspected a broken install.

Agent behavior is nondeterministic, so one query may trigger a skill on one run and miss it on the next. A single run per query is unreliable evidence. Aisha should run each eval query several times, with 3 as a reasonable starting point, and compute its trigger rate: the fraction of runs in which the skill was invoked.

She then compares the rate with a threshold, for which 0.5 is a reasonable default. A should-trigger query passes when its rate is above the threshold, and a should-not-trigger query passes when its rate is below it. A costing prompt that triggered in 2 of 3 runs passes; one that triggered once fails.